**My instinct is to test Claude Cowork on work I already know inside out, not something unfamiliar. Is that sensible?**

Yes, and it is what Austin Lau of Anthropic advises new Claude Cowork users to do. In his June 2026 article he recommends starting with a real task you know well. His reasoning is that familiarity makes the result easy to judge: you will see immediately where Claude is strong and where it needs context from you, and you already know what "good" looks like for that task. This is the fourth of his five steps for a first 10 minutes with Claude Cowork, the task-delegation workspace in the Claude desktop app.